Signing in twice in a row with the `ant` CLI for the Claude API can put both sign-ins under the same name, even when only the first command mentions it:

```bash
ant auth login --profile work
ant auth login
```

The second line names no profile (the name a sign-in is stored under), so it uses whichever one is currently in effect, here `work`. The first line caused that, and setting `ANTHROPIC_PROFILE` for a sign-in would have done the same. The profile in effect is called the active profile, and it starts out as `default`.